**Run the first sync from the repo root**

The folder you are standing in during the first Claude Managed Agents sync decides where the record of created resource IDs lands. Running from a subfolder puts it there, while running from the repo root puts it in the recommended place. That record is what lets the next run update existing agents and environments without creating second copies, so it has to be committed. The record is `claude-lock.json`, written by `ant apply` in the Anthropic CLI (2.18.0 or later).